**Per-machine provisioning on Windows, `apt` on Linux**

An enterprise that provisions Claude Desktop on third-party (3P), the app's managed third-party inference setup, per machine on Windows uses the `.msix` package, choosing x64 or arm64 to match the processor. Arm devices get Claude MSIX (arm64) from:

```
https://claude.ai/api/desktop/win32/arm64/msix/latest/redirect
```

Linux devices take a different route, pulling the app from Anthropic's repository with `apt`. That platform is in beta, and its installer format is `.deb`.